**We turned on task budgets in an interactive Claude Sonnet 5.5 app, and once the model called a user's message injected text. Is the budget to blame?**

Task budgets (in beta) add a countdown much like a harness-made token or budget countdown, but they haven't been seen to cause this misread, in which the model mistakes a real message for prompt injection. Even so, if it happens while a task budget is set, try the session without one.

Also check whether your harness adds its own countdown after tool results. That kind can trigger the misread on Claude Sonnet 5.5, so leave it out of interactive sessions where users can type mid-turn.